**Twenty Agent Skills installed. How much of all that is sitting in Claude's context before the user types a word?**

Very little. An Agent Skill is a directory containing a `SKILL.md` file plus optional reference files and scripts, and at startup only two fields from each Skill are pre-loaded into the system prompt: the `name` and `description` in its YAML frontmatter. With twenty Skills, that means twenty names and twenty descriptions.

Everything else stays on the filesystem. Claude opens `SKILL.md` with bash Read tools when a task calls for that Skill, and it opens the Skill's other files the same way, only as needed. This filesystem model is the basis of progressive disclosure, meaning content is loaded in stages as the task requires it.